A developer who wants Claude to operate a browser through the Anthropic TypeScript SDK has to bring two pieces: a browser driver and a URL policy, since the SDK ships neither. An example that drives a browser over the Chrome DevTools Protocol can be found in the GitHub repository `anthropics/claude-quickstarts`. The driver for the beta browser toolset (`browser_toolset_20260801`) is written as a subclass of an abstract class that the SDK does ship, named `BetaAbstractBrowserToolset20260801`.